**Decision guide: diagnosing an ad problem with the Supermetrics plugin**

Three skills in the Supermetrics Ads & Marketing Analytics plugin for Claude address different worries about paid advertising. The choice depends on the question being asked, and each description here comes from the plugin's Claude marketplace listing.

**If the worry is stale creative, choose `ad-fatigue`.** This skill checks Meta, TikTok, LinkedIn and other connected ad platforms for creative fatigue. The ads it picks out show two signs, rising frequency (how often people see the ad) and falling CTR (click-through rate), and they are the ones that need a creative refresh. The listing gives "ad fatigue" as a phrase to use it for, and marks the skill analysis only.

**If the worry is money going out too fast or too slowly, choose `budget-pacing`.** It sets month-to-date spend against budget across ad platforms and gives a month-end forecast for each channel. Questions such as "are we on track with spend" belong here. This skill is also analysis only.

**If a single account needs a review, choose `ad-account-audit`.** Working through Supermetrics, it reviews one account on a one-off basis and ranks its findings by severity. The listing names six platforms for it: Google Ads, Meta Ads, Microsoft Advertising, LinkedIn Ads, TikTok Ads and Snapchat.

**If a finding calls for a change,** the plugin-wide rule applies. The listing states that the plugin's analysis is read-only and that changes need the user's OK.